**Can I disable the Compliance API after getting Enterprise Frontier Safeguards, and does it reach our parent organization?**

*One of our Claude Console organizations, on Claude Models on Google Cloud (Anthropic managed), got Enterprise Frontier Safeguards. Where's the off switch for the Compliance API? And are its sibling organizations recording now too?*

You have no way to switch the Compliance API off yourself in a Claude Console organization that has Enterprise Frontier Safeguards (EFS), a beta feature.

On your second question, the parent relationship doesn't carry it. When the organization sits under a parent organization, the Compliance API extends neither up to that parent nor across to the parent's other organizations. Check Verification Portal links separately, though: accepting the EFS terms does enable the Compliance API for other eligible organizations linked to your Verification Portal profile.